An equity research associate covers forty companies and is about to run his first financial analysis with Claude across the whole list at once, using prompts he has never tried. The recommended practice for financial analysis workflows with Claude is to test on smaller datasets before scaling to full analyses. He picks two or three companies and takes them through all three phases: Retrieve (pull data from an enabled integration such as Daloopa, S&P Global or FactSet), Analyze (calculate metrics and identify trends) and Create (produce the memo, presentation or dashboard). Only after that trial does he extend the prompts to the full list. Using each provider's data may require a separate subscription or API key from that provider.